**Who contributes what in Anthropic's Claude Opus 4.7 customer webinar**

"Building Products on Claude Opus 4.7 — A Customer Success Story with Solve Intelligence and Blitzy" is an on-demand webinar from Anthropic. It brings two sides together: a member of Anthropic's Applied AI team, and founders and product leaders from the customer companies Solve Intelligence and Blitzy. The table compares their roles.

| | Anthropic | Solve Intelligence and Blitzy |
|---|---|---|
| Featured speakers | Marius Buleandra, Applied AI team | Sanj Ahilan, co-founder and Chief Research Officer (Solve Intelligence); Sid Pardeshi, co-founder and CTO (Blitzy) |
| Prompting in production | Practical prompting guidance | How each team thinks about prompting strategy at scale |
| Lessons learned | Not listed as a contributor | Accounts drawn from building on Claude |

Prompting is the topic on which the two sides are paired. Viewers get guidance from Anthropic, and they also hear how two companies approach prompting in their products.

The lessons learned belong to the customer teams. Solve Intelligence and Blitzy explain what makes the model capable for their particular use cases and describe the challenges they navigated. They also talk about what surprised them and what failed to work at first. Finally, they identify the design decisions that made the biggest difference, which Anthropic also describes as the decisions that unlocked the most value.